**Eval for a skill**

An eval, as taught in the Claude Academy course AI Fluency for Scientists (beta), is a reusable way to tell whether a skill did a good job. The skill here is one the learner has made so that Claude does part of their work the way they would. An eval has two parts: it names the attributes of a good output, and for each attribute it says what passing looks like.